Two thinking outcomes are possible for a hosted agent, and the developer selects neither one directly. On a Claude 4.5 model, Claude reasons against a token budget that is set in advance and stays unchangeable, which is called extended thinking. On any other model, Claude itself determines whether thinking is needed and how much, which is called adaptive thinking. The product that assigns these modes is Claude Managed Agents, and its agents offer no `thinking` field through which a different type could be requested.